**If I need to change where an Anthropic organization webhook points, must I delete it and make a new one?**

No. The Admin API has an update request, and it can change an endpoint's `url`, `name`, `description`, `enabled_events`, or `state`. These are the routes for listing, creating, reading, updating, and deleting organization webhook endpoints, which are in beta on the Claude API:

```
GET    /v1/organizations/webhooks                        list
POST   /v1/organizations/webhooks                        create
GET    /v1/organizations/webhooks/{webhook_endpoint_id}  get one
POST   /v1/organizations/webhooks/{webhook_endpoint_id}  update
DELETE /v1/organizations/webhooks/{webhook_endpoint_id}  delete
```

The `webhook_endpoint_id` is the endpoint's ID, which starts with `wep_`. Include the `anthropic-beta: webhooks-2026-10-07` header on each request. An Admin API key can make all of them.